Priya maintains a script that loads her company's Claude activity into a spreadsheet. It crashes on old rows about PDFs, Google Drive and Gmail toggles because she never defined columns for them.

Those rows come from the Compliance API activity feed, `GET /v1/compliance/activities`. A `claude_user_settings_updated` activity holds an `updates` array, and seven of its entry types share one shape: `multimodal_pdfs_enabled`, `gdrive_enabled`, `google_drive_search_enabled`, `gmail_integration_enabled`, `google_calendar_integration_enabled`, `research_mode_enabled` and `computer_use_enabled`. Each has optional `current_value` and `previous_value` fields that are a boolean or null, so one parser handles all seven, provided it accepts true, false, null and absent.

```json
{
  "type": "google_calendar_integration_enabled",
  "previous_value": false,
  "current_value": true
}
```

Of the seven, only `google_calendar_integration_enabled` is among the settings whose changes are recorded. Older events may list other settings, which explains why her crashes involve old rows.